**Worktree resume and ref-tracked plugins in Claude Code 2.1.81**

Session resume in Claude Code changed for worktrees in version 2.1.81, released March 20, 2026: resuming a session that had been in a worktree switched back to that worktree. Ref-tracked plugins changed in the same release. They began to re-clone on every load so that they picked up upstream changes, an improvement to plugin freshness.